Picture a Claude Managed Agents coordinator (beta) whose roster holds a reviewer by ID, a test writer by ID and `{type: "self"}`, the entry for copies of the coordinator. A session changes some configuration just for that run. The coordinator and its self copies pick up the change, while the reviewer and test writer keep the configuration they were created with, because overrides never propagate to agents referenced by ID. That is the scope of `agent_with_overrides`, the session-creation option for overriding agent configuration.